**An extension is installed but off after moving to Claude Enterprise**

A user may get a notification that a desktop extension was installed but left off once Claude Desktop has moved from a cloud provider to Claude Enterprise. This happens when the user had entered a value, an API key for instance, in a setting that is marked sensitive, because such values are excluded from the migration. The fix is to re-enter the value under **Settings > Desktop app > Extensions** and then switch the extension on. The user also needs to reset which of the extension's tools are on or off, as those switches aren't migrated.